**Questions and answers on datapack-builder**

*Where does it live?*
It is a skill in the Investment Banking plugin within Anthropic's GitHub repository anthropics/financial-services.

*What does it produce, and for whom?*
The output is a standardized financial data pack: an Excel workbook with consistent structure, proper formatting and documented assumptions, ready for an investment committee. Private equity, investment banking and asset management are the fields that it addresses.

*Which inputs can it draw on?*
It extracts, normalizes and standardizes data from CIMs (Confidential Information Memorandums), offering memorandums, SEC filings, web search or MCP servers.

*When is it the right tool?*
Its description lists M&A due diligence, private equity analysis, investment committee materials, and standardizing financial reporting across portfolio companies.

*When should it be skipped?*
The description says not to use it for simple financial calculations or for working with already-completed data packs.

*How can a reader tell an input from a calculation in the finished workbook?*
Font color shows the difference, and the colors, taken from the xlsx skill, are mandatory. All hardcoded inputs, including historical data and assumptions, appear in blue (RGB 0,0,255), a color not used for normal text. Formulas and calculations appear in black (RGB 0,0,0). Links to other sheets appear in green (RGB 0,128,0).

*Can a total simply be typed in?*
No. Rule 6 tells Claude to build every subtotal, total, ratio and derived metric as a formula, on the grounds that this ensures accuracy and allows dynamic updates.